**Why installing the plugin alone doesn't give Claude diagnostics**

Diagnostics in Claude Code come from a language server program, for example `pyright` or `rust-analyzer`, that Claude Code launches by looking up its command name on your `PATH`. Installing that binary is a separate step that you do yourself. The plugin that connects Claude Code to it is called a code intelligence plugin, and it depends on the binary being present on the machine.